A hobby beekeeper who knows a little Python wants a terminal script: one question goes out, and Claude's answer appears on screen. A single Messages API call through the Anthropic Python SDK covers it.

`client.messages.create` receives `model`, `max_tokens` and `messages`, a list of dictionaries that each have a `role` and a `content`:

```python
import anthropic

client = anthropic.Anthropic()

response = client.messages.create(
    model="claude-opus-5-6",
    max_tokens=16000,
    messages=[
        {"role": "user", "content": "When should I add a honey super?"}
    ]
)
for block in response.content:
    if block.type == "text":
        print(block.text)
```

The loop is there because `response.content` is a list of content blocks, and not all of them are text. The script reads `block.text` only where `block.type == "text"`. Created with no arguments, the client resolves credentials from the environment, for example `ANTHROPIC_API_KEY`.